**Getting a 409 when deleting a Claude project via the Compliance API. Why?**

The documented cause is attached chats. Anthropic's Compliance API only lets you delete a project when no chats are attached to it, and `DELETE /v1/compliance/apps/projects/{project_id}` returns a 409 status if chats exist. So check whether the project you named in `project_id` still has chats, and send the request again once it has none.

When the condition is met, a successful call returns HTTP 200, and the project is hard-deleted along with its documents and files, role assignments, sync sources, and its knowledge base if RAG is enabled.